A CAD designer has a model of last year's mounting plate, and a new customer drawing is close to it. To save a step, she asks Claude to edit the old file directly.

The rfq-to-quote skill of the Claude for Manufacturing plugin tells Claude to decline that in one line. Her case is path B of the design step: open a different prior part's model in Autodesk Fusion, apply the drawing's changes and save the result. The adapted model is always a new document, and the prior model is never overwritten or written to. If the prior part model turns out to be unavailable, the line falls back to path C2, which builds the model from the drawing in a new document, and the skill states the fallback with its reason.